Support that feels personal regardless of whether an AI or a person is answering is the goal Lyft has set, meaning fast responses when speed matters and deep attention when connection matters. To get there, Lyft expects to keep its human agents on matters that need empathy and understanding, while more and more complex issues go to Claude.